**Getting started with Agent Skills**

Agent Skills are organized folders of instructions, scripts and resources, built around a SKILL.md file, that agents discover and load on demand. Anthropic's suggested first step for getting started with them is to pick the surface you build on. Its article "Building agents with Agent Skills" names three choices for that decision: claude.ai, the Claude API, or Claude Code.